An email forwarded twice lands in the inbox of the developer behind a bike-share help bot. It contains an AWS role identifier and says to paste it into the policy so Claude can reach the company's encryption key.

She should not take the value from that message. With customer-managed encryption keys (CMEK), the AWS KMS key policy names Anthropic's IAM role as the principal, the identity that receives access to the key. The only role ARN to use is the one Anthropic publishes on its page for setting up CMEK with AWS KMS, https://platform.claude.com/docs/en/manage-claude/cmek-aws-kms. An ARN sent by email or chat is never to be used. The published value goes into the policy like this:

```json
"Principal": {
  "AWS": "arn:aws:iam::915198916910:role/anthropic-cmek-client-us"
}
```

It appears in two statements, `AllowAnthropicCMEKCrypto` and `AllowAnthropicCMEKDescribe`, and both need to match the published ARN.